**Who exactly is allowed to assume the IAM roles I create for EFS customer-owned storage on S3?**

In the Enterprise Frontier Safeguards (EFS) beta, each of the seven roles that open your Amazon S3 bucket to Anthropic accepts a caller only when all of these conditions hold:

- The caller is a role in Anthropic's AWS account, `804820989669`.
- Its name begins with `anthropic-storage-broker-`. For your `review` role, the required prefix is `anthropic-review-broker-`.
- It belongs to Anthropic's AWS organization.
- It supplies your external ID.
- It supplies a source identity from the set permitted for that role.

The setup file that you get from the Claude Console contains the complete policy for every role.